Several teams can share a single oncall memory in Slack without erasing each other's notes, because every setup run only appends the part for the team doing it. During that run, Claude walks the person through the steps, checks which tools are reachable, and learns how the team handles oncall. Each team does this once, in its own monitoring channel where its alerts arrive. The skill responsible is `oncall-init`, from Anthropic's claude-tag-oncall plugin.